**Q: Am I right that Claude affected Mintlify's business results too, like retention, and not only how fast it shipped?**

Both improved, according to Anthropic's case study of Mintlify, the developer documentation platform. On shipping speed, Mintlify's team released features at 3-4x its previous rate, and the time from feature request to deployment dropped from 3-4 weeks to 1-2 weeks. On the business side, customer retention improved by 15%. The case study also described Mintlify's Claude-based AI documentation assistant as a competitive differentiator, one that prospects specifically cited as a reason for choosing Mintlify.